**The `device_extension` resource in Zoom Phone scopes**

`device_extension` is the resource name in the Zoom Phone granular OAuth scopes that link entities to devices. The Zoom plugin's `granular-scopes.md` reference, part of Anthropic's knowledge-work-plugins repository, lists `phone:write:device_extension` for the endpoint Assign an entity to a device and `phone:delete:device_extension` for Unassign an entity from the device. Both come with an `:admin` or a `:master` suffix.

```
phone:write:device_extension:admin
phone:write:device_extension:master
phone:delete:device_extension:admin
phone:delete:device_extension:master
```